Leaving space for the answer is why a Claude thinking budget has to stay below `max_tokens`. With `max_tokens` at 4,096, a budget of 4,096 breaks the rule and 2,048 follows it. The floor is 1,024 tokens. The budget goes in `budget_tokens`, inside a `thinking` object of type `"enabled"`:

```json
{"type": "enabled", "budget_tokens": 2048}
```

This Messages API setting is extended thinking, a deprecated feature for earlier models. Claude 4.7 and later return a 400 error for it.